A regional theater's Java reporting app retries a name lookup every hour for three Claude projects whose IDs start with `chan_`. Each attempt yields `Optional.empty()` for `projectName`.

The app is already using the correct call. For `chan_` IDs in Usage and Cost Analytics API reports by project (beta, header `analytics-usage-cost-2026-08-24`), names come from Get Project Usage. That call returns no name when the project is private, has been deleted, or has no name. The field is `project_name` (`projectName` in Java and PHP, `ProjectName` in C# and Go), and the missing value is `null`, which appears as `None` in Python, `nil` in Ruby, `Optional.empty()` in Java and `""` in Go. Those IDs might never be matched to names, so the app should display the ID as a fallback label.